An event handler that assumes every evaluation end has a preceding start will meet an exception in Claude Managed Agents (beta). If a session is interrupted with an outcome active but before the grader has started checking work against the rubric, the stream still delivers a `span.outcome_evaluation_end` event. No `outcome_evaluation_start` came before it, so `outcome_evaluation_start_id` holds an empty string and there is no start event to look up. The `result` value on such an event is `interrupted`.